**Q: Where was Eve Legal heading with its product when Anthropic profiled it?**

The month before Anthropic's case study, Eve Legal, the AI-native platform for plaintiff-side law firms, expanded from managing cases to optimizing firms. That expansion covered attorney workloads, case prioritization, and revenue projections. Next on its stated roadmap were deeper agentic workflows, multi-step drafting, and agents that learn from a firm's feedback on everything from writing style to case strategy. Those roadmap items were plans at the time. Co-founder and Chief Product Officer Matt Noe described the direction as "Personalizing it per case, per lawyer, and per organization," adding, "Those are all the areas where we are pushing towards."